**Q: `code_execution_tool_result`: how many shapes do I need to handle?**

Three. In a Claude Messages API response, a `code_execution_tool_result` content block has a `tool_use_id` string and a `content` field, and `content` comes in one of these forms:

- `code_execution_tool_result_error`, which carries an `error_code`
- `code_execution_result`, the ordinary result with readable `stdout`
- `encrypted_code_execution_result`, which the API returns in place of `code_execution_result` when the code called the web search tool

Switch on `content.type` and give each form its own branch. Code that handles only the error and the ordinary result will miss the encrypted case, where standard output arrives as `encrypted_stdout` and there is no `stdout` field.